`<database>_upgraded` on Kubernetes, or `${POSTGRES_DB}_upgraded` on Docker Compose, is the database left behind when a backup of self-hosted Claude Managed Agents is restored. It still contains what clients wrote in the window between the backup and the restore, records that the restored deployment no longer has. Dropping it cannot be reversed. Leave it in place until you're sure none of those records are needed.